A loop that reads usage, compares the cost with a limit and then halts the session is the wrong way to cap spend in Claude Managed Agents (beta). The platform can enforce the limit itself: it prices consumption at public list rates on a continuous basis, and once list cost hits the cap, every thread stops ahead of its next model request and pauses. To get this, set a session budget, a hard dollar cap whose amount is given in cents ("500" is $5).